`strings` piped into `grep` is a fast way to locate class and property names in the Anthropic C# SDK for the Claude API:

```bash
strings ~/.nuget/packages/anthropic/*/lib/*/Anthropic.dll | grep -i <term>
```

The names found can go straight into `Program.cs`. If a member name is wrong, the compiler points at it within a few seconds with `error CS1061: 'X' does not contain a definition for 'Y'`. That loop is quicker than a `dotnet run` reflection probe, whose first compile is slow.